The Escalation table in the practice profile template of Anthropic's product-legal plugin (claude-for-legal repository) has three columns: Trigger, Escalates to and Via. Its template rows send a pattern from the "usually blocks" calibration list to the general counsel (GC). A novel issue that is not in the calibration table goes to the product counsel, then to the GC if unclear. A regulatory inquiry tied to a launch goes to the GC immediately.